**Q: Will I have to log in to Microsoft every time I open Claude Desktop? And I hit Disconnect once, but my work account still showed up afterward. Why?**

You won't be asked each session. The Claude for Government Microsoft 365 connector stores sign-in tokens encrypted on your device, and they persist across restarts. Selecting **Disconnect** deletes the connector's stored tokens from the device.

What you saw is expected with brokered sign-in, the path that uses the operating system's account picker rather than a browser. There, the device's work or school account is managed by the operating system, so it remains after you disconnect. Selecting **Connect** again shows the account picker.